If Claude is reached by way of Microsoft Foundry, the Bedrock, AWS and Google Cloud packages of the Anthropic TypeScript SDK are not the ones to install, since each of those serves another platform. Foundry has a dedicated npm package:

```bash
npm install @anthropic-ai/foundry-sdk
```

Once that command has run, the TypeScript project has access to the client built for this platform, which is called `AnthropicFoundry`.